**The prefix check and system prompt timing**

The prefix check is a Claude API check that a request to Claude Opus 5.6 can fail when the system prompt has been edited partway through a conversation. The request then returns a 400 error. To avoid it, apply a revised system prompt only to conversations that haven't begun yet. For a conversation already under way, leave the system prompt untouched and put the additional instructions in a new message.